Claude Startups, Anthropic's program for founders building companies on Claude, lets members book office hours with Anthropic's Applied AI team. The sessions are virtual. Anthropic listed them in its October 6, 2026 announcement among the program's additional benefits, under the heading of staying close to Anthropic and alongside help with reaching Claude users and access to community events.